# Decision guide: getting information out of your mail with Claude for Outlook

Claude for Outlook, the Outlook add-in for Pro, Max, Team, and Enterprise plans, retrieves information in several ways. The right request depends on where the information sits.

| Where the information is | What to do |
| - | - |
| A long thread | Ask "What's been decided and what's still open?" |
| An old email you recall only by topic | Ask for a search, such as "When did we last discuss the cap with Fernwood?" |
| A `.docx` or `.xlsx` file on the open email | Ask directly, such as "Summarize the attached memo" |
| A `.pptx` attachment | Open the deck in PowerPoint |
| A PDF attachment | Save the file and upload it through the sidebar |
| Spread across the attendees of your next meeting | Ask "Prep me for my 2pm" |

A thread summary covers the whole conversation, every reply and forward included, and reports decisions, open items, and who owes what. Each claim cites its email, and selecting the citation opens that message.

A search is a keyword search of your own mailbox, using words Claude picks from your request. The results are citations that open the source message, so you can check each answer against the original.

Word and Excel attachments are read inline without your opening them, while PDFs currently are not. For a slide deck, the Work across M365 apps capability, which shares context among Claude's add-ins for Outlook, Excel, PowerPoint, and Word, loads the thread as context in PowerPoint.

Meeting prep yields a one-page brief built from the last thread with each attendee and any attached documents, showing open items and what each person last said.